When an organization's hook in Claude Code takes a tool out of the session's pool, a plugin a person installed cannot put it back by listing it again, and the order in which the hooks ran makes no difference. Tools that the organization's hooks add are likewise kept in the form the organization's plugin tiers gave them. This protection does not reach additions from a plugin the organization has seated further out in the chain than the guarding mod, since that plugin runs outside it. The guard in question is the sec-default mod's hook on the `tool.list` event.